Windows administrators who kept Claude Code managed settings in `C:\ProgramData\ClaudeCode` received notice on December 3, 2025, that a future version would drop support for that path. Claude Code 2.0.58, the release that made the announcement, changed which folder took priority: when it existed, managed settings preferred `C:\Program Files\ClaudeCode`.